`[platform policy — verify against live docs]` is a citation tag in the launch-review skill of Anthropic's product-legal plugin (claude-for-legal repository). It marks platform rules cited without fetching the live page: Apple App Store Review Guidelines, Google Play policies, Meta / Snap / TikTok creator rules, ESRB / PEGI descriptors, card-network rules and app-store in-app-purchase policies. The skill forbids `[settled]`, its tag for stable references, on any platform policy, saying these change without notice and the model's snapshot is almost always stale. If the launch hinges on a platform rule, Claude is to fetch the current policy page in-session before relying on it.